**Raw media capture in Zoom Video SDK is Linux-only, right? Windows just gets desktop UI?**

That's mistaken. According to the `build-zoom-video-sdk-app` skill in the Zoom plugin for Claude (anthropics/knowledge-work-plugins), the Linux and Windows Video SDKs are both C++ SDKs, and both support raw media capture and injection. What separates them is their intended use: the Linux SDK is aimed at headless bots, and the Windows SDK is aimed at desktop applications. The skill covers Linux in `linux/SKILL.md` and `linux/linux.md`, with an API reference in `linux/references/linux-reference.md`. Windows is covered in `windows/SKILL.md`, with its API reference in `windows/references/windows-reference.md`.